The chat summary defined by the lead-finder skill's output template, in Anthropic's Small Business plugin, begins with the number of companies on the prospect list and one sentence on what the customer profile turned out to be. It ends with a part headed "About this list". There Claude reports how many of the owner's customers the list was built from, the profile in one line, whether sourcing was via Apollo or web research, how many companies met the bar, and how many more were found and cut for weak fit.